The cold-start-interview skill in the ip-legal plugin, part of Anthropic's claude-for-legal repository, tells Claude to explain how to connect any connector that shows as not connected. Its example uses Anaqua, an IP management system. In Claude Cowork the path is Settings → Connectors → Add → Anaqua → sign in. In Claude Code the user adds the Anaqua MCP to their config or does it via `/mcp`.